**Collaboration and productivity as the stated aims of a Claude–Slack integration**

Simplifying collaboration and boosting productivity are the two goals that one Claude marketplace listing sets out for connecting Claude to Slack. According to the listing, users reach those goals through two actions carried out directly once the connection is made: sharing messages and creating canvases. The listing making this claim, found on claude.com, belongs to the Slack connector.